A biotech tooling team's deploy job uploads a plugin version and immediately tries to make it the one members get. The second call fails with a conflict. On another day, a bundle full of sample datasets is turned away for its size.

Both responses have defined meanings in the Plugins API for Claude Enterprise organizations. A `409` has three causes: a name is taken, a version's `content_scan` reads `processing`, or a conflicting upload is in progress. When the scan is still processing, the error carries the `error_code` `scan_pending`, and the job should retry once the scan finishes. A plugin name that the marketplace already holds carries `plugin_name_taken`.

A `413` means that the request body is over the size limit. That limit is 200 MB for an upload and 32 MB for marketplace validation, the check of marketplace content before connecting it. The dataset bundle must shrink below 200 MB before it is uploaded.